**How much shared storage, and of which kind**

Tens of gigabytes of storage is enough for a Kubernetes binder design run when the model weights already sit in the container image. The storage class decides where pods can be scheduled. ReadWriteMany, where available, lets them run on any GPU node. ReadWriteOnce is the fallback, acceptable for a first run, and it requires pinning all pods to a single GPU node through a `kubernetes.io/hostname` selector. Either way, Binder Gauntlet's Route B (anthropics/life-sciences) uses a single PersistentVolumeClaim that each job mounts at `/work`.